**Must a Java tool class for Claude be a bare data holder with string fields?**

*I assumed the logic had to live in a separate service class.*

No. In the Anthropic Java SDK, a tool class (one passed to `addTool()` on the beta `MessageCreateParams` builder) may use an enum as a parameter type, and it may hold its own behavior in a method such as `execute()`. That method can return an ordinary object with public fields.

```java
enum Unit { CELSIUS, FAHRENHEIT }

static class GetWeather {
    public String location;
    public Unit unit;

    public Weather execute() {
        return new Weather(unit == Unit.CELSIUS ? "27C" : "80F");
    }
}

static class Weather {
    public String temperature;

    public Weather(String temperature) {
        this.temperature = temperature;
    }
}
```

In a hand-written tool loop, your code parses Claude's call into a `GetWeather` instance, invokes `execute()`, and sends the `Weather` object back as the result.